Inputs designed to make changed code raise an exception are what an agent should use when it runs the things it has not yet run during a pull request review. Claude agents in the pull request review crew, a quickstart in the GitHub repository anthropics/claude-quickstarts, work from prompt files, and the one carrying this direction for a final pass is `prompts/again.md`. It applies to each changed function or branch.